Drone survey crews work in valleys with patchy signal, and their flight-log assistant used to give up after five failed uploads, losing the measurement it had just computed.

For Claude Managed Agents, the Python reference custom tool loop (beta namespace, Python 3.11+, `anthropic` 2.19.0+) layers two kinds of retry. The SDK's own is set on the client:

```python
sessions = AsyncAnthropic(max_retries=10).beta.sessions
```

On top of that, the loop retries inside `while True`, with no limit on attempts. It does so for statuses 408, 409, 429 and 5xx, and for an `APIError` with no status code, which it counts as 500:

```python
status = getattr(error, "status_code", None) or 500
```

A failed `sessions.events.send` is repeated after `await asyncio.sleep(10)`, so every 10 seconds, and a failed event stream reconnects after `await asyncio.sleep(1)`. Since nothing caps these attempts, a failure with one of those statuses keeps the loop retrying for as long as it persists.